The Inductive Bio MCP server in the Claude marketplace provides two tools, named `list_available_models` and `predict_properties`. Through this server, users can access Inductive Bio's models for the physicochemical properties LogD (lipophilicity) and pKa (acid/base ionization). The listing's Tools entry shows these two names and no others:

```
list_available_models
predict_properties
```